**Skipping manual JSON decoding in the Claude Rust SDK**

With a raw JSON schema for structured outputs, PHP code finds the text block and calls `json_decode()`, and Ruby code finds it and calls `JSON.parse`. The Claude Rust SDK covers both steps with a single call on the response, and the result can be stored as a `serde_json::Value`.

```rust
let response = client.messages().create(params).await?;

let contact: Value = response.parse_output()?;
println!("{}", contact["email"]);
```

That call is `parse_output()`, written with `?` as `response.parse_output()?` once `client.messages().create(params).await?` has returned.